**Always billed and never billed attempts**

Attempts in server-side fallback, the Claude API beta that retries refused requests on another model, include three cases with simple billing:

| Attempt | Billed |
| --- | --- |
| Answered the request | Yes |
| Skipped by sticky routing | No |
| Couldn't start | No |

Sticky routing is the behavior that skips the first model on later turns when the request keeps its `fallbacks` field. Declined attempts are not in this table because they follow their own rules, based on when the decline happened.